The privilege analysis in the memo template of subpoena-triage, a skill in Anthropic's claude-for-legal litigation-legal plugin, is labelled a first-pass read, and the final call belongs to counsel rather than to the skill. Two of its lines carry the `[SME VERIFY]` tag, which marks a point that still has to be verified. One records whether attorney-client privilege or work product is likely implicated, and in which categories. The other lists further privileges: trade secret, HIPAA, state privilege and common interest.